The escape-room company's hint generator has run on Claude Opus 5 since launch, and players complain that long hints crawl onto the screen. Its developer plans to pay for quicker output and wonders which Opus version costs least.

Fast mode, turned on with `speed: "fast"` in a Messages API request, gives up to 2.5x higher output tokens per second at premium prices. Per million tokens, Claude Opus 5.5 and Claude Opus 5.6 each cost $8 USD for input and $40 USD for output. Claude Opus 5 is dearer: $10 USD for input, $50 USD for output.

Availability differs too. Fast mode for Claude Opus 5 is a research preview, accessed through an account manager, and for Claude Opus 5.6 it exists on the two Claude Models on Google Cloud platforms. On the Google managed one, Google Cloud sets fast mode prices, so these figures don't apply there.